**To keep continue requests tiny, I plan to send just the new message and the previous id. The server has my `output_config` and `model` from the first call anyway, doesn't it?**

That strips too much. A Claude API message thread (beta) keeps `system` and `tools` from the create request, and those two you must leave out. Fixed fields follow the opposite rule: `model`, `thinking`, `output_config`, `tool_choice`, `context_management`, and the rest of that group have to be sent on every request of the thread, with the same values as on the create request. A different value returns a 400 error with the code `thread_fingerprint_mismatch`.

So store the fixed values when you create the thread and attach them to each continue request. The SDK thread helper does this resending on every turn if you would like it handled for you.